**Decision guide: is Colibird a fit for your Claude Code setup?**

Four questions, based on Colibird's listing among the plugins in the Claude marketplace, help decide whether this plugin matches what you need.

1. **Do you work in Claude Code?** Colibird is a set of skills, and Claude Code is the product that the listing says they help.

2. **Which computer do you use?** Colibird's listing names two platforms, Mac and Windows PC. The plugin is described as helping Claude Code read content on either one.

3. **Is your material among the listed kinds?** According to the listing, the skills cover Office documents, files, OneDrive, Teams, Calendar and Mail. If what you want Claude Code to read falls in that group, it is within the plugin's stated scope.

4. **Do you want replies drafted for you to send?** Besides reading, the skills help Claude Code compose responses. These are drafts, and the listing leaves the sending to you.

One prerequisite remains after these questions. The plugin works through LMCP, Colibird's connector, and the listing states that the LMCP app is required. Plan on having that app before relying on the skills for either reading or drafting.